A full re-sync is required after changing a Ping Identity attribute mapping for Claude, because an incremental sync does not update existing records. In PingOne, trigger a full provisioning cycle from the Claude app's provisioning settings; disabling and re-enabling provisioning may be needed to force a complete re-push. In PingFederate, trigger a full sync in the outbound provisioning channel. Verify that the updated emails appear in provisioning logs before asking people to log in again. This applies to Claude Enterprise plans and Console organizations using SCIM provisioning.